**Model passes outrank individual changes**

If money is tight, a Claude API latency experiment funds all passes over model configurations (the quick first pass, the first full pass of survivors, then their later passes) before it measures other changes alone on the eval, which are ranked by expected saving. Ahead of everything sit the single-request, log and count routes, led by caching, and combinations come last. Work halts wherever funds end. This spend order governs a measured latency search once its final re-run reserve is set aside.